What separates an AI that demos well from one that operates in production? For Brendon Geils, CEO of Athena Intelligence, it is reliable execution of complex, detailed, multi-page instructions, which he said Claude delivers where other models drift or generate false information. His team also reported that competitors degraded as complexity grew, whereas Claude's quality stayed consistent over hundreds of pages of context and dozens of decision points. Anthropic's case study carries both claims about Claude in general and names Sonnet 4.5 and Opus 4.6 as the models then dividing Athena's work.